**Q: I'm new to this. Our team uses Python, TypeScript, C# and Go, and we want Claude through Amazon Bedrock. What do we install?**

The client SDK reaches Claude in Amazon Bedrock, which serves the Messages API on the `bedrock-mantle` endpoint, through a package or module made for Bedrock. The form varies by language. Python adds the `bedrock` extra to `anthropic`, TypeScript and C# have their own Bedrock packages, and Go uses a `bedrock` path under the v2 SDK.

```bash
# Python
pip install -U "anthropic[bedrock]"

# TypeScript
npm install @anthropic-ai/bedrock-sdk

# C#
dotnet add package Anthropic.Bedrock

# Go
go get github.com/anthropics/anthropic-sdk-go/v2/bedrock
```

Run the line that matches each project's language.